**Does changing a Bundle's plugins leave a record?**

Changing the plugins of a Claude Tag Bundle leaves a record behind. Such a change affects what Claude runs in Slack: a Bundle supplies tools to attached channels and workspaces, and an added plugin's hooks and MCP servers run in the sessions using that Bundle. Claude Enterprise organizations, the only ones with access to the beta Claude Tag API, can make these changes by updating the Bundle's plugin list. The record that a plugin change produces is a Claude Tag Activity Feed event.